A logistics firm prototyped its dispatch assistant on the Claude API and now deploys it on Google Cloud Vertex AI with Claude Sonnet 5.5. The developer copies over the code that turns on reporting of mismatched reasoning blocks and assumes it works there unchanged.

That reporting belongs to preserved thinking, where a replayed `thinking` block must match the conversation that produced it, and its controls are in the `thinking-binding-controls-2026-08-01` beta. Platforms that offer the preserved-thinking betas use the same beta names, but they take them differently. A correct name therefore doesn't show that the beta was passed correctly.

The developer should first establish which platform the code targets: Claude API, Claude Platform on AWS, Amazon Bedrock, Google Cloud Vertex AI or Microsoft Foundry. Then he checks in that platform's own documentation whether the beta is offered and how to pass it.